A bioinformatician at a core facility receives a dataset from a collaborating lab with no notes on how it was processed. Before training anything, she needs to know whether the numbers are still whole read counts or have already been rescaled.

This matters because scvi-tools needs raw integer counts. The scvi-tools troubleshooting guide in Anthropic's bio-research plugin checks the main matrix `adata.X` of the AnnData object in two ways: it prints the maximum and tests whether the stored values equal their integer versions. If the data turns out to be normalized and `adata.raw` is not None, the guide recovers it from there:

```python
import numpy as np
print(f"X max: {adata.X.max()}")
print(f"Contains integers: {np.allclose(adata.X.data, adata.X.data.astype(int))}")

if hasattr(adata, 'raw') and adata.raw is not None:
    adata = adata.raw.to_adata()
```

The recovery step only runs when the collaborators kept a `raw` copy in the object.